An engineering manager at a logistics firm is asked by his team what they need to settle before letting an AI coding tool act on their repository without someone prompting it each time. He wants a short list to put on the agenda.

The Code with Claude session on building a proactive agent workflow with Claude Code names three items: the trigger, the context, and the steering. Its description presents these as the decisions behind any routine. Routines, in that description, are what make Claude Code a proactive teammate, one that reads a repository and opens a pull request before the developer has opened a laptop. Because the three decisions are said to apply to any routine, the manager can use the same agenda for each one the team plans. Attendees are told they will learn these decisions and watch a routine being built end to end.